**I assumed that when my PreToolUse hook crashes, Code Mode blocks the tool call. Can I still rely on that?**

No, not by default. In Code Mode, Claude Code runs scripts that make tool calls, and a PreToolUse hook that errored used to refuse such a call. Claude Code 2.1.329 (November 19, 2026) changed that: a PreToolUse hook that errors no longer refuses a script's tool call, which matches how hooks behave outside Code Mode.

When a hook must refuse the call on failure, set this field on it:

```json
"onFailure": "block"
```

The setting applies to command hooks, HTTP hooks and MCP tool hooks. Review any such hook that you counted on as a guard and add the field where a failure has to stop the call.